Felix, a translator, wants every future job in his Cowork project to use British spelling and a different model, and he would rather say so than dig through settings. His agency deploys Claude Desktop with its own model provider and has turned on the project coordinator, so he can ask in the project's chat.

There, Claude can change the project's instructions, the standing guidance applied to every session in the project. It can also change the model that new threads start with. Open threads that follow that model switch too, so the change reaches work already under way.

Unless Auto mode is on, Claude shows Felix each change and saves it once he allows it.